The `details` object is part of every sign-out error in the Claude platform's beta organization Users API. It contains the `error_code` string, and each error has its own details type, for example `BetaCannotSignOutOwnerErrorDetails`, `BetaCannotSignOutSelfErrorDetails` and `BetaCannotSignOutPrimaryOwnerErrorDetails`. For the owner error, the documented shape is as follows.

```
error_code: "cannot_sign_out_owner"
details: BetaCannotSignOutOwnerErrorDetails
  error_code: "cannot_sign_out_owner"
```